August 31, 2026 is the dividing date on Bedrock and Vertex for edited conversation history sent to Claude Fable 5.1. Accounts and projects whose first use of Claude on those platforms falls on that day or later get the 400, while for older ones the error is possible but not certain. In general this model gives no uniform outcome. The behavior is called preserved thinking, and its opt-in controls beta covers Vertex, Bedrock, Claude Platform on AWS and the Claude API, with no confirmation for Foundry.